`settingSources` and `CLAUDE_CODE_DISABLE_CLAUDE_MDS` both keep CLAUDE.md instruction files away from Claude in the Claude Agent SDK, but their reach differs. Leaving `'user'` or `'project'` out of the `settingSources` option drops that whole settings source, its CLAUDE.md included. Setting the environment variable `CLAUDE_CODE_DISABLE_CLAUDE_MDS=1`, passed through the `env` option, turns off every CLAUDE.md file.